`summarize_long_document` is one of three prompts scored with the Promptfoo evaluation toolkit in the Claude Cookbook guide "Summarization with Claude" (August 7, 2024), and it had the highest mean score for both older models in the recorded run: about 1.48 with Claude 3.5 Sonnet and about 1.52 with Claude 3 Haiku. Second place went to `guided_legal_summary`, at 1.33 for Claude 3.5 Sonnet and 1.44 for Claude 3 Haiku. `basic_summarize` came last, with 1.09 and 1.42 respectively.